Between lookups, a wallpaper retailer's Python agent runs every reply through a cleanup function that collapses whitespace and shortens long passages, including the ones holding Claude's reasoning. The request after the first lookup is rejected with status 400.

The cleanup is the cause. With thinking enabled on a model such as `claude-opus-5-6`, a response can contain thinking blocks, the content blocks that hold the reasoning. The Claude API returns a 400 error when a tool loop has edited or rebuilt them.

Anthropic's inventory agent tutorial never touches those blocks. It uses `response.content` itself as the assistant message, and adds that message before the tool result:

```python
messages.append({"role": "assistant", "content": response.content})
# build the tool_result blocks, then:
messages.append({"role": "user", "content": results})
```

The retailer can still tidy strings for the screen, provided the history receives the original content.